**Q: For quick, simple calls I'd like to disable thinking on Claude Opus 5.5. I assume I just switch it off in the request?**

That assumption is mistaken: thinking can't be turned off on Claude Opus 5.5. The model uses always-on adaptive thinking, so there is no off setting to send. Anthropic's guidance for developers is to leave the `thinking` field out of the request and to set depth with `effort` instead. For your simple calls, then, `effort` is the control that decides how deeply Opus 5.5 thinks. If you are migrating existing code, remove the `thinking` field from requests to this model and express the depth you want through `effort`.